**What `thread_limit_error` actually counts**

`thread_limit_error` has "thread" in its name, yet the limit behind it counts agents. In Claude Managed Agents (beta), a workflow (a program that an agent writes to run many agents) can start 1,000 agents over its run's whole life. Session threads are where those agents work, and the server can run a failed agent again on a new thread. A run might therefore own more than 1,000 threads without having exceeded the limit.